**The run function in a Claude TypeScript tool runner definition**

`run` is the field of a `betaZodTool()` definition that contains the code executed when Claude calls that tool. It belongs to the tool runner, which is in beta in the Claude TypeScript SDK and manages the tool use loop. The function can simply wrap the same lookup that a manual loop would call, so existing logic is reused unchanged. The helper requires Zod 3.25.0 or later.

```typescript
import { betaZodTool } from "@anthropic-ai/sdk/helpers/beta/zod";
import { z } from "zod";

const getForecast = (city) => `${city}, next three days: 38F, 45F, and 52F, sunny`;

const forecastTool = betaZodTool({
  name: "get_forecast",
  description: "Get the weather forecast for the next few days for a city.",
  inputSchema: z.object({
    city: z.string().describe("The city to check"),
  }),
  run: async ({ city }) => getForecast(city),
});
```